**Pending** and **Rejected** are the labels the Claude Console displays for a user profile marked for Enterprise Frontier Safeguards (EFS). For an approval, the Console displays nothing. A platform sees the approval through the API by calling `GET /v1/user_profiles/{id}` and reading `programs.efs` (`Programs.Efs` in C# and Go). With the Anthropic Python SDK, where `profile_id` is the customer's user profile ID:

```python
client = anthropic.Anthropic()

profile = client.user_profiles.retrieve(profile_id)

print(profile.programs)
```